A legal operations analyst has just connected the team's e-signature tool, weeks after the contracts assistant was set up. He wants it recognized without repeating the whole interview.

The commercial-legal plugin in Anthropic's anthropics/claude-for-legal repository handles this through a flag on its cold-start-interview skill:

```
/commercial-legal:cold-start-interview --check-integrations
```

The flag re-runs the availability check for CLM (contract lifecycle management), e-signature, document storage and Slack. It updates the `## Available integrations` section of the team practice profile at `~/.claude/plugins/config/claude-for-legal/commercial-legal/CLAUDE.md`, and it does not re-interview anyone. The skill describes it as the option to use when someone connects or disconnects an MCP, a connector to an outside tool, and wants the plugin to notice without rerunning the full setup. Removing a tool is handled with the same command.